A Windows developer starting with Claude Managed Agents (beta) who signs in through Anthropic's `ant` CLI should keep the sign-in and the code in the same place. When the sign-in happens in the Linux subsystem, the code also has to run there to find it. The CLI is installed there with `curl -fsSL https://platform.claude.com/install/ant.sh | sh`. That subsystem is WSL, short for Windows Subsystem for Linux.